**`/plugin`: the Built-in tab and the `Used by` row**

`/plugin` received two additions in Claude Code 2.1.333, released November 30, 2026. The Built-in tab listed built-in plugins by group with plain names and showed the ones that an organization's settings lock on or off. The `Used by` row listed the mods that call a noun another mod provides. Mods are plugin code that extends Claude Code, and a noun is something a mod offers for mods to call.